**We're about to revise our AI policy. The ai-governance-legal profile picks up the new wording on its own, right?**

The template puts that step on you. In the practice profile written by the cold-start-interview skill of ai-governance-legal (Anthropic's claude-for-legal repository), the AI policy commitments section is extracted from the company's AI policy on a recorded date. Its note says that if the policy changes, you should re-run setup or edit the section.

The entries to revisit are the prohibited uses, the required safeguards, the disclosure obligations to customers, employees or affected parties, the approved vendors or tools, and the prohibited vendors or tools. Those last two can be written as lists, or marked "maintained in allowlist" and "maintained in blocklist".